A product launch post can replace enthusiasm with evidence: lead with a number, cite concrete research, explain the new feature plainly, and swap a sweeping promise such as "change the way sales teams work" for results that can be measured. Those four edits carry the labels Data-driven, Confident, Innovative and NOT hype-driven in the before/after LinkedIn example from the brand-voice-enforcement skill, part of the Brand Voice plugin by Tribe AI. The company in that example is a fictional B2B SaaS business, so its research figures (50,000 activities, 200 teams) are illustrative only.